One client of a robotics-tooling marketplace has no interest in its apps and simply purchases Claude API access from it. The marketplace onboards clients to Enterprise Frontier Safeguards (EFS), in beta, on Claude Models on Google Cloud (Google managed), creating a user profile for each.

An end customer who buys API access gets a profile with `access_type` set to `passthrough`. In the Python SDK, with an eligibility list ID and the default workspace's ID:

```python
client = anthropic.Anthropic()

profile = client.beta.user_profiles.create(
    name="Example Co",
    access_type="passthrough",
    policy_attestations={
        "efs_edc_20261119": {
            "type": "list",
            "eligibility_list_id": "elst_011CZkZEw1jJdr7oATSiWoB2",
        },
    },
    workspace_id="wrkspc_01JwQvzr7rXLA5AGx3HKfFUJ",
    betas=["platform-efs-attestation-2026-11-05"],
)
```

The field's spelling depends on the language. The Java and PHP SDKs call it `accessType`, while C# and Go call it `AccessType`.